A 3D-print farm's assistant offers Claude three abilities: shell access on the print server, a custom filament-stock check, and web search. The developer must sort out which calls need an answer from the farm's code.

The block type in the Claude API response settles it. A `tool_use` block comes from a client tool, which the developer's code runs and answers with a `tool_result`. That covers the user-defined stock check and also the Bash tool, a client tool even though its schema comes from Anthropic.

A `server_tool_use` block comes from a tool that Anthropic runs, and its `id` begins with `srvtoolu_`:

```json
{
  "type": "server_tool_use",
  "id": "srvtoolu_01A2B3C4D5E6F7G8H9",
  "name": "web_search",
  "input": { "query": "nozzle temperature for PETG filament" }
}
```

The API executes that search internally, so the assistant never replies to it with a `tool_result`.